**Seeing which External Storage an organization has**

A developer who wants an inventory of an organization's External Storage on the Claude API can get one with a read request. The entries come back with the newest at the top and older ones after it. The request is a `GET` to `/v1/organizations/external_storage`, a beta endpoint named List External Storage, and on the Claude API its full URL is `https://api.anthropic.com/v1/organizations/external_storage`.